**The user asks something else mid-build**

Stop delaying once the user speaks. With the async build still running on the Claude API, Anthropic's advice is to add a space plus the following to your reply to `wait`:

```text
If a message from the user follows that you have not answered and it needs a tool call, make that call now. Otherwise write your reply in a response with no call, even if you can only say that the work is still running. Do not call wait in that response.
```

The user's words go at the end of that message, after any late results. This is how a held wait call ends early.